"I sent one request and the browser never moved," says a developer building a meal-planning app that should check grocery pickup slots online. The response from `claude-opus-5-6` held only tool calls, and no page had been opened.

That is how the browser use tool on the Claude API works. Anthropic runs no browser actions. The tool (`browser_toolset_20260801`) operates as an agent loop inside the application:

1. Claude returns calls to member tools, the individual browser operations such as `navigate` or `read_page`.
2. The executor, the app's own code that drives the browser, carries them out.
3. The app sends the results back in its next Messages API request.

These steps repeat until Claude replies in text instead of asking for more calls. The meal planner therefore needs its own browser automation and a loop around the request. The tool isn't currently available in Claude Managed Agents.